# Porting notes: file names and calls in Claude Managed Agents across SDKs and the `ant` CLI

Moving Claude Managed Agents (beta) file handling from Python to another language is largely a matter of spelling. The table covers the two identifiers whose casing changes most.

| Meaning | Default spelling | Java | PHP | C#, Go |
|---|---|---|---|---|
| ID of a file | `file_id` | `fileId` | `fileID` | `FileID` |
| Session filter on the file list | `scope_id` | `scopeId` | `scopeID` | `ScopeID` |

The behavior behind each name is the same in every language.

**File ID.** When an upload is mounted, the platform mints a new file ID for the instance that lives in the session. Those per-session copies do not count toward Files API storage limits.

**Scope filter.** On `GET /v1/files`, the filter's value is a session ID such as `sesn_abc123`, and the request must carry the `managed-agents-2026-04-01` beta header. Every file in the response has an `id` and a `filename`.

**Removal.** Taking a file out of a session calls for a third kind of ID, the session resource ID (for example `sesrsc_01ABC...`), handed back when the resource is added or listed. The endpoint is `DELETE /v1/sessions/{session_id}/resources/{resource_id}`. Python writes it as:

```python
client.beta.sessions.resources.delete(resource.id, session_id=session.id)
```

Go and C# call `client.Beta.Sessions.Resources.Delete()`, Java and Rust call `client.beta().sessions().resources().delete()`, and PHP calls `$client->beta->sessions->resources->delete()`.

**Shell scripts.** The `ant` CLI splits the work into two command groups. Mounted resources belong to `ant beta:sessions:resources list` and `ant beta:sessions:resources delete`, while session-scoped files come from `ant beta:files list`.